A motion design student looks at the portfolio page Claude made for him and finds it too still. Nothing happens when he moves the cursor over a project or scrolls down, and he does not know how to program such reactions himself.

Claude can write the HTML, CSS and JavaScript that add functional behavior to a webpage. That covers hover effects, scroll animations, and interactive elements that respond to user actions. He continues the conversation and describes the behavior and how restrained it should be:

```
Add hover effects on the project cards—maybe a subtle shift or border change. When I scroll to a section, have the heading fade in slightly. Nothing flashy, just refined interactions that show attention to detail.
```